**Soil test results the script cannot read**

A garden center's advice bot has a soil test tool that returns a chatty paragraph. When Claude Haiku 5.5 writes a script to compare plots, the script fails to extract the acidity values.

In programmatic tool calling on Claude Platform (code execution tool `code_execution_20260120` or later), Claude's code calls the tool and deserializes the result, meaning it converts the returned string into data. Parsing failures are fixed in two places. The tool must return string data that can be deserialized, and JSON works well:

```json
{
  "type": "tool_result",
  "tool_use_id": "toolu_01",
  "content": "[{\"plot_id\": \"P4\", \"ph\": 6.2}]"
}
```

The tool description should also document the output format clearly, for example: "Returns a JSON array of objects with `plot_id` (string) and `ph` (number)." The `content` must be a string or `text` blocks; images and documents are rejected.